**Field guide to the `request completed` line**

Each install of a Claude Enterprise MCP tunnel has an `mcp-proxy` log, and that log is the evidence that an install can serve calls. You need the evidence from a remaining install before you stop a departing one. Skipping the test is allowed only when calls already fail on every install.

**Producing a line.** An organization member opens their connector settings in claude.ai, finds the connector, clicks **Connect** to sign in, and asks Claude to use one of its tools.

**Finding the line.** The commands look back 2 minutes, so run one within 2 minutes of the call, with the cluster context, name and directory of the install whose log you want.

Helm:

```bash
kubectl -n mcp-tunnel logs -l app.kubernetes.io/component=gateway \
  -c mcp-proxy --prefix --tail=-1 --since=2m | grep "request completed"
```

Docker Compose:

```bash
docker compose logs --since 2m mcp-proxy | grep "request completed"
```

**Reading the line.** Two fields matter. Pick the line whose `request_host` is the connector's hostname, then read `status`, which is the response from your MCP server.

| What you see | Meaning |
| --- | --- |
| `200` or `202` at the time of the request | The tunnel works. |
| `401` before sign-in | This is normal. |
| Another status for the call | Find where the request failed. |
| No line for the call | Find where the request failed. |

**Knowing when to stop.** A request can arrive at any connected install. As a general rule with several clusters or hosts, read every log and repeat the call until each shows a new line, unless the procedure names the install to test. For a removal, keep going until a remaining install logs `200` or `202`.